A developer helping his sister's catering business watches Claude set up a lookup through Zapier and asks why it doesn't just call an action with the obvious name.

The Zapier reference in the build-connector skill of Anthropic's Small Business plugin explains that Zapier action names aren't intuitive and guessed names will fail, so it says never to guess them. The tool for the job is `inspect_zapier_actions`, part of the Zapier MCP server's tool set. It inspects the currently enabled apps and actions and resolves the exact schema before execution. The reference says to call it before every execute call, whether the next step is `execute_zapier_read_action` or `execute_zapier_write_action`. For the catering lookup, Claude is to inspect first, take the parameter schema from the result, and only then run the action.